**Can I just add the Samsara MCP plugin to Claude on my own, and does using it count against anything?**

An administrator is involved first: someone with that role in your organization must enable MCP access before you can use Samsara MCP, the plugin that connects Claude to your Samsara account. Having a Samsara login isn't enough without that step. As for usage, the plugin's listing in the Claude marketplace says it may count toward your organization's Samsara plan and AI credits. The word there is "may", so it is stated as a possibility, and it concerns the organization's plan and credits.